A developer who wants responses that fit an application's goals more closely can tell Claude why an instruction exists, beyond what it requires. Current Claude models, among them Claude Haiku 4.5 and the Claude 4.6 and later models, can generalize from a stated reason. Once the prompt says why a behavior matters, the model knows more about the aim and can target its reply to it. Anthropic's prompting guidance for the Claude API calls this practice adding context to improve performance.